"One page, one deliverable" is a rule in `artifact-style.md`, the shared style file of the small-business plugin in Anthropic's knowledge-work-plugins repository. It tells the plugin's skills not to deliver a page twice. A skill publishes the artifact, which is the HTML page it built in the house style, and it never also hands over the same content as a downloadable .html file.